A consultant has two clients who both ask for a script that reports the release history of their Claude plugins. One is a retailer on Claude Enterprise. The other is a small software studio whose only account is a Claude Console organization. Before quoting the work, she needs to know whether one script can serve both.

It cannot. The script would call List Plugin Versions (`GET /v1/organizations/plugins/{plugin_id}/versions`), which belongs to the Claude Plugins API, and the Plugins API is available to Claude Enterprise organizations only. Claude Platform (Claude Console) organizations do not have it, which rules out the studio.

The retailer qualifies under one further condition: organizations with HIPAA readiness enabled cannot use the Plugins API either. She should confirm that this setting is not enabled for the retailer before she starts writing code.